The `type` parameter in the TestDino release tools can be given in either of two forms: the display form or the canonical form. Both are accepted, but the `testdino-releases` skill, which guides Claude's use of tools such as `create_release` and `update_release` in the TestDino plugin, states a preference. In the skill's words, "canonical lowercase values are safest." This is a recommendation from the skill and does not rule out the display form.